To make sure that nothing merges without the approvals a team wants, the team requires them with GitHub branch protection. This matters when using PR Steward, the pull request agent. Approving and merging are actions that PR Steward is designed to avoid, yet Anthropic's service doesn't refuse a merge from a session in an Anthropic-hosted environment. Merging is among the requests that GitHub's branch rules control.